**Decision Guide: Scoping a Zoom Co-Browsing Form Project**

The Form Completion Assistant use case in the partner-built Zoom plugin (anthropics/knowledge-work-plugins) uses the Zoom Cobrowse SDK for co-browsing, meaning live guidance from an agent who sees the customer's form. These questions map its advice to planning choices.

**Where does the work start?** The use case begins with identifying high-abandon forms and reviewing the industry's privacy requirements. It continues with setting up an auth server using JWT authentication, integrating the customer SDK, training support agents on co-browsing and privacy controls, and finally measuring results and iterating based on analytics.

**What should be budgeted?** Its estimates are 2–3 weeks of integration development, 4 training hours per agent, and roughly $0.05 per assistance minute for the Zoom SDK.

**Does the form span several pages?** Multi-page forms can lose the session. The solution is session persistence across page navigation:

```javascript
const settings = {
  multiTabSessionPersistence: {
    enable: true
  }
};
```

**Should entries survive a reload?** Save a draft before assistance:

```javascript
const formData = new FormData(document.getElementById("loan-application"));
localStorage.setItem("form_draft", JSON.stringify(Object.fromEntries(formData)));
```

On page reload, the draft is parsed, and every field located by `[name="..."]` gets its saved value back.

**Are contacts kept in HubSpot?** The use case records the session as an activity on the contact:

```javascript
await hubspot.contacts.createActivity(contactId, {
  type: "cobrowse_assistance",
  timestamp: Date.now(),
  properties: {
    form_type: "loan_application",
    duration: sessionDuration,
    completed: formCompleted
  }
});
```

The activity has the type `"cobrowse_assistance"`, a timestamp, and three properties for the form type, the duration and completion.